Suppose a Claude API request that uses prompt caching comes back showing 500 for `input_tokens`, 60,000 for `cache_read_input_tokens` and 4,000 for `cache_creation_input_tokens`. The input occupied 64,500 tokens of the context window, not 500, because none of the three figures is excluded. These numbers are found in the `usage` field, which accompanies every response and records what the request consumed.